**How do I point Claude Code at our staging federation setup?** *I expected some Claude Code-specific federation setting and found none.*

You don't need one. Claude Code and the Claude Agent SDK authenticate from the same Workload Identity Federation profiles as the Claude SDK and the `ant` CLI. A profile is a named configuration file that lets you switch environments without changing code.

Both tools resolve the active profile in the standard order: `$ANTHROPIC_PROFILE`, then `<config_dir>/active_config`, then the name `default`. If `configs/staging.json` exists in your configuration directory, select it with:

```bash
export ANTHROPIC_PROFILE=staging
```

Running `ant profile activate staging` also works, provided `ANTHROPIC_PROFILE` isn't set to something else.